Code that watches a session for error events will miss one kind of problem in self-hosted Claude Managed Agents (beta). The session stays idle and emits no error, while the work item has failed and the only explanation is a line in the worker's log. That pattern appears when the worker claims the session but cannot mount an attached memory store, which is known as a mount failure.